**Failing a Claude Code plugin eval run when a mocked tool gets bad input**

A run reported as `aborted` with score 0, naming a server, a tool and a reason, is what `claude plugin eval` produces when Claude calls a mocked MCP tool with input that breaks the mock's guard. The guard pairs dotted paths into the input with a constraint: a type (for example `string`, `number`, `boolean`, `array`, `object`), a `/regex/`, one literal, or several permitted literals in a list. Mocks have no guard unless the author adds one, through the `expect` frontmatter key (Claude Code v2.1.269 or later).

```markdown
---
expect:
  limit: number
  owner.name: "/^[a-z]+$/"
---
No results.
```